**Briefing: Anthropic's article on multi-agent coordination patterns**

On April 10, 2026, Anthropic published "Multi-agent coordination patterns: Five approaches and when to use them," a Claude Platform article. An earlier Anthropic post had examined when multi-agent systems provide value and when a single agent is the better choice. The April article addresses teams that have already made that call in favor of multiple agents and now need to decide how those agents should coordinate.

Anthropic reports having seen teams pick a pattern because it sounds sophisticated rather than because it fits the problem. Its recommendation is to begin with the simplest pattern that could work, watch where it struggles, and evolve from there.

Five patterns are covered, each matched to a kind of work:

- Generator-verifier suits quality-critical output with explicit evaluation criteria.
- Orchestrator-subagent suits clear task decomposition with bounded subtasks.
- Agent teams suit parallel, independent, long-running subtasks.
- A message bus suits event-driven pipelines with a growing agent ecosystem.
- Shared-state suits collaborative work where agents build on each other's findings.

Generator-verifier, in which one agent produces output and another evaluates it, comes first. Anthropic calls it the simplest multi-agent pattern and among the most deployed. The earlier post introduced it as the "verification subagent" pattern, and the April article switched to the broader name because the agent doing the generating need not be an orchestrator.